**Where to manage service accounts over the Claude API**

An organization that needs to create a service account, look one up, change it, archive it or control which workspaces it is tied to does so through a single family of paths. Listing all service accounts falls in that family too, as do adding, listing and removing a service account's workspaces. The shared prefix is `/v1/organizations/service_accounts`, and the Claude API reference files these eight operations under Service Accounts in its beta organization area. Callers authenticate with an `org:admin`-scoped OAuth access token, since Admin API keys are refused.